**`/.well-known/oauth-protected-resource`: the root probe**

`/.well-known/oauth-protected-resource` is the root well-known URI for protected resource metadata, the document in which an MCP server names its authorization server. During well-known fallback in the Model Context Protocol (MCP) specification 2026-07-28, the client requests it after the sub-path version, such as `/.well-known/oauth-protected-resource/mcp`, is not found:

```http
GET /.well-known/oauth-protected-resource
```

An MCP server that hosts its metadata at this location replies with resource metadata that includes the authorization server URL.